**Single responsibility for custom skills**

Single responsibility is a design principle that the Claude Cookbook sets for custom skills, the packages that teach Claude an organization's workflows and domain knowledge. Under it, each skill focuses on one area of expertise and lives in a clearly named directory with a single purpose, such as `financial_analyzer/` or `brand_guidelines/`. When a task spans more than one area, the recommended approach is skill composition: combine several skills rather than building one mega-skill. Composition avoids duplication.